**Letting sibling widgets see where a key came from**

For one MCP App widget copy in Claude to skip a server-versus-client timestamp comparison during the supersession election, it has to know the origin of the other copy's key. That origin travels with the `BroadcastChannel` messages: those posted by `announce()` and the `born` message that answers a sibling's `hello`. The `peers` Map, which holds received messages, also declares it in its value type. The field is `keySource`, shown here in a TypeScript handler's `born` reply.

```ts
channel.onmessage = (ev) => {
  const msg = ev.data;
  if (!msg || msg.instanceId === instanceId) return;
  if (!keyFinalized) return;
  if (msg.type === "hello") {
    channel.postMessage({ type: "born", instanceId, orderKey, seq, keySource });
  }
  peers.set(msg.instanceId, msg);
  recompute();
};
```